**Alert hook script input on an SSH host**

An alert hook script in a Claude Desktop SSH remote session is a command that the Claude Code engine on the host runs as the SSH user. The engine passes it the event as JSON on standard input, with fields such as `hook_event_name`, `session_id`, and `cwd`. The `Stop` event also carries Claude's last message, so the script should forward only the fields that the alert needs.